The `auth:` parameter of `ClaudeLanguageModel` sets the credential in Claude for Foundation Models, the beta Swift package that brings Claude to Apple's Foundation Models framework. It takes one of three modes. `.appAttest` lets an app ship with no back end, `.proxied` sends requests through a back end that you run, and `.apiKey` is for iterating during development.

```swift
ClaudeLanguageModel(name: .sonnet5, auth: .apiKey("YOUR_API_KEY"))
```